**Our policy only allows hooks from plugins. I assumed that when a skill's hooks get blocked in Claude Code, the skill still keeps its `allowed-tools`. Does it?**

Not from Claude Code 2.1.304 onward. That release changed how skills behave under a policy that allows hooks from plugins only. If a skill is used in the main conversation and the policy keeps its hooks out, the skill no longer gets its `allowed-tools`.

The change is described with those conditions together: the plugins-only hook policy is in force, the skill is used in the main conversation, and its hooks are the ones being kept out. In that case the skill goes without both its hooks and its `allowed-tools`.